Claude Platform on AWS is one of the platforms where OpenTelemetry (OTel) tracing covers two APIs. Messages API tracing is available on all models, and so is Managed Agents tracing. OTel describes work as spans, each one a step such as a model request or a tool use, grouped into a trace. The coverage on Claude Platform on AWS matches the coverage on the Claude API and on Claude Models on Google Cloud (Anthropic managed).